**Input that grows faster than the visible conversation**

A multi-turn Claude API conversation can consume more room, and more input tokens, than its visible messages suggest. Part of the difference can be reasoning left over from previous turns, measured at its full length even when only a summary was shown. That reasoning is held in thinking blocks, and thinking takes up space in the context window. Retention is decided model by model, so the rule for `claude-opus-5-5` should not be assumed for `claude-sonnet-4-6`. Thinking block clearing removes earlier blocks, at the price of Claude losing that reasoning and the prompt cache missing from the first cleared block.